**What a second question about the same document looks like in usage**

A user asks a follow-up about a contract two minutes after the first question, and the application resends the identical system message with its `cache_control` marker. Because the entry is still within its lifetime, the Claude Messages API writes nothing new, leaving `cache_creation_input_tokens` at 0. Only the new question is counted in `input_tokens`. Every token of the cached system message, contract included, is reported in the prompt caching field `cache_read_input_tokens`.